Human grading means that a person looks at the model-generated answer, compares it to the golden answer (the eval's reference), and assigns a score. The Claude Cookbook recipe "Building evals" (March 3, 2024) calls it the most capable grading method, because it can be used on almost any task. It is also extremely slow and expensive, particularly for a large eval. The recipe therefore advises mostly avoiding eval designs that require human grading where that is possible.